# Worked example: growing a Claude Code marketplace to three plugins

A team's Claude Code plugin marketplace lists one plugin, and two more must be added. The first new plugin has a GitHub repository to itself, and the second sits in a monorepo folder. Since every distributed plugin is one object in the `plugins` array of `.claude-plugin/marketplace.json`, the array gains two objects.

```json
{
  "name": "my-marketplace",
  "owner": { "name": "Your Name" },
  "plugins": [
    {
      "name": "my-first-plugin",
      "source": "./plugins/my-first-plugin",
      "description": "A greeting plugin to learn the basics"
    },
    {
      "name": "second-plugin",
      "source": { "source": "github", "repo": "your-org/second-plugin" },
      "description": "Kept in its own repository"
    },
    {
      "name": "third-plugin",
      "source": { "source": "git-subdir", "url": "your-org/monorepo", "path": "tools/third-plugin" },
      "description": "Kept in the monorepo"
    }
  ]
}
```

All three entries use the fields that cover most cases. Users type `name` before the `@`, as in `second-plugin@my-marketplace`, and read `description` while browsing in `/plugin`. The `source` changes shape with the location of the files: a path string inside the marketplace directory, an object outside it.

The first plugin is stored in the marketplace, so a relative path fits. The second is a whole GitHub repository, which calls for `github`. The third is a subdirectory of another repository, which calls for `git-subdir`; its `url` uses the `owner/repo` GitHub shorthand here, and a git URL is also accepted.

Test by installing as well as validating. If `./plugins/my-first-plugin` were missing, `claude plugin validate` would still pass, and `claude plugin install` would stop with `Source path does not exist: <path>`, naming the absolute location that Claude Code checked.